Sending `user.define_outcome` to a Claude Managed Agents (beta) session starts an outcome, which is an iterate loop graded against a rubric. A grader assesses the agent's work in this loop. The evaluation shows up among the session's events under names matching `span.outcome_evaluation_*`, so those are the events to follow when you want to see how the grading went.